While building a Claude Code plugin, Aisha keeps hitting two slowdowns. Each time she adds a skill to the plugin she quits and relaunches Claude Code to try it. And when one of her hooks fails, she restarts with `--debug` just to learn what the script complained about.

Claude Code 2.1.98, released April 9, 2026, improved both loops. The `/reload-plugins` command began picking up plugin-provided skills without requiring a restart, so after adding a skill she runs `/reload-plugins` in the same session. Hook errors shown in the transcript also began to include the first line of stderr, the script's error output, so that a failure can be diagnosed without `--debug`. Only the first line is included, which gives Aisha a reason to have her hook print its most useful message first.